**Q: My agent has grown to about 400 tools and I'm passing all of them to Claude on every call. Is there a built-in way to handle a catalog this size?**

Yes. The tool search tool on Claude Platform is designed for catalogs of hundreds or thousands of tools. A request without it places every tool definition in the context window before any work begins. With tool search enabled, Claude looks through your catalog when it needs a capability, and just the tools it finds get loaded. Your 400 definitions still travel in the request's `tools` array, but the ones marked `defer_loading: true` stay out of the context window until a search turns them up. Both variants of the feature work with Claude 4.5 and later models.